**Header or path: where the workspace ID belongs**

A workspace ID can travel in a request header or inside the URL when a Claude Managed Agents session is created with the beta Create Session endpoint. The example that uses `anthropic-workspace-id: $ANTHROPIC_AWS_WORKSPACE_ID` and a region in the host (`aws-external-anthropic.$AWS_REGION.api.aws`) is the one for Claude Platform on AWS. The example with `projects/...`, `locations/global` and `workspaces/...` segments in the path of `claude.googleapis.com`, and without that header, belongs to Google Cloud (Anthropic managed).